`sudo install -m 0400 -o 65532 -g 65532` writes the new connect token to `data/connect-token` on a Docker Compose install of a Claude Enterprise MCP tunnel. Run it from the deployment directory. It replaces the stored token, so confirm beforehand that your secrets manager holds the old token, and keep the old token there until it's revoked.

```bash
(
  sudo -v && printf 'Connect token: ' && read -rs TOKEN; echo
  [ -n "$TOKEN" ] && printf %s "$TOKEN" |
    sudo install -m 0400 -o 65532 -g 65532 /dev/stdin data/connect-token &&
    sudo ls -l data/connect-token
)
```

The listing should show the current time and a size above zero.